**Q: What steps does a transformation go through in the AWS Transform plugin?**

According to its listing in the Claude plugin marketplace, each transformation in AWS Transform follows the same four phases in order: assess → plan → transform → validate. The listing calls this workflow strict and gives the reason as "so nothing is skipped". Assessment comes first, a plan follows, the transformation is then carried out, and validation closes the sequence. Because the listing applies it to each transformation, the order is the same for a .NET Framework modernization as for a SQL Server to Aurora migration. The listing also describes human-in-the-loop checkpoints at every stage.